A tutoring platform serves many schools from one application on Claude Models on Google Cloud (Anthropic managed). Each school has its own workspace inside a single Google Cloud project. A reviewer asks what stops a request for one school from landing among another school's resources.

The answer is the application's own code. Workspaces in one project keep resources apart, but they don't limit who can read, use or manage those resources. Identity and access management (IAM) roles are granted on the project and apply to all of its workspaces. With a workspace for each customer, separation depends on the application sending the right workspace ID.

On this platform the workspace is named in the request's base URL. The code that maps a school to its workspace ID and builds that URL is the part the team needs to get right and test.